**`sshHostAllowlist` and SSH sessions in Code**

`sshHostAllowlist` lists the hosts for SSH sessions in the Code part of Claude Desktop. On installs that an organization manages, SSH sessions stay off until hosts are listed there. Claude Desktop v19.28495.1 (2026-12-15) moved SSH sessions in Code from beta to generally available for third-party (3P) deployments and left these defaults unchanged. One behavior was new: removing a host from the list also ends the work running on that host, within minutes.